Comparing the events of a Bedrock stream before and after an upgrade to the `anthropic` Python SDK 1.x can reveal one missing item. The 0.x releases passed along events of a type unknown to the SDK, whereas 1.x silently leaves them out of what the stream yields. The only frame known to vanish for this reason is `amazon-bedrock-invocationMetrics`.